**Why two colleagues start with different permission settings**

Yuki, a consultant on a Max plan, notices her new conversations let Claude proceed without asking, while her client on an Enterprise plan gets approval requests. Both have the new Claude experience, which combines chat and Claude Cowork; the sign is a message box without "Chat" and "Cowork" options. There, the permission setting in the message box offers two choices. **Auto** is rolling out as the default on Pro, Max, Ultra, and Team plans. **Manual** is the default on Enterprise plans, except in the Cowork side panel in Chrome. If Yuki prefers approving actions herself, she can select Manual: when her last choice in a browser or app was Manual, new conversations in that browser or app keep starting in Manual. Someone who has never chosen a mode starts in the default.